**Q: I gave Claude a few different tools and assumed it would make one tool call per question and then answer. Is that how it works?**

Not always. When an application gives Claude multiple tools (functions your code runs on Claude's request), a single user question can require several of them in sequence. Take "What day is 103 days from today?": Claude first has to get the current date, and only afterward can it add 103 days to that date. The result is a multi-turn conversation in which Claude makes more than one tool request before it produces a final answer. Code written for exactly one request and one result will stop too early, so your application needs to handle the repeated back-and-forth automatically.